Three Opus versions can lose returned reasoning because of the account that generated it. If a conversation includes thinking blocks from a different account whose good standing has ended, the Claude API may discard them and let the request proceed without an error. For teams using the Opus family, this rule on blocks from an account that isn't in good standing reaches requests to Claude Opus 5, Claude Opus 5.5, and Claude Opus 5.6.